`kubectl -n mcp-tunnel get pods,secrets` verifies the cleanup after you delete a compromised Claude Enterprise MCP tunnel's Secrets on Helm. It should list nothing from the install, apart from renewal pods that stay on Argo CD. If a failed setup Job or its pods appear, remove the Job and its objects:

```bash
kubectl delete job,sa,role,rolebinding,netpol -n mcp-tunnel \
  --field-selector metadata.name=mcp-tunnel-setup
```

When an object stays on Argo CD, remove its `argocd.argoproj.io/hook-finalizer` finalizer, for example with `kubectl edit`.